**I'm porting a Python Bedrock script for Claude to TypeScript. Are the client options still `aws_access_key` and friends?**

They become camelCase, and the client comes from `@anthropic-ai/bedrock-sdk`:

```typescript
import AnthropicBedrock from "@anthropic-ai/bedrock-sdk";

const client = new AnthropicBedrock({
  awsAccessKey: "<access key>",
  awsSecretKey: "<secret key>",
  awsSessionToken: "<session_token>",
  awsRegion: "us-west-2"
});

const message = await client.messages.create({
  model: "global.anthropic.claude-opus-4-6-v1",
  max_tokens: 256,
  messages: [{ role: "user", content: "Hello, world" }]
});
console.log(message);
```

This calls Claude Opus 4.6 on Amazon Bedrock's `bedrock-runtime` endpoint. `awsSessionToken` is for temporary credentials. You can drop the keys and rely on the default AWS credential providers, such as `~/.aws/credentials` or the `AWS_ACCESS_KEY_ID` and `AWS_SECRET_ACCESS_KEY` environment variables. For models numbered 4.6 or lower, install with `npm install @anthropic-ai/bedrock-sdk@0` and pin it, because they don't support the latest SDK's default API version, `2026-10-21`, on Bedrock.